**Date-conditional instructions and their replacement**

A date-conditional instruction tells Claude to act one way before a given date and another way after it. In an Agent Skill on Claude Platform, it counts as time-sensitive information to avoid, because it will become wrong:

```markdown
If you're doing this before August 2025, use the old API.
After August 2025, use the new API.
```

The better layout states the current method plainly and moves legacy details under an "Old patterns" heading, which supplies historical context while leaving the main content uncluttered.